**A CLI in my agent's sandbox quits on launch saying the API key looks malformed. The key is correct.**

The CLI isn't seeing your key. Claude Managed Agents (beta) substitutes `environment_variable` vault credentials at egress, when the request leaves, and everything inside the sandbox sees only an opaque placeholder. A client that validates the credential's format at startup might reject that placeholder before it sends anything.

The same cause breaks clients that compute a request signature from the secret, such as AWS SigV4: they sign with the placeholder and produce an invalid signature. This credential type suits clients that send the secret value verbatim in an outbound request, in a location (`header` or `body`) that the credential's `injection_location` enables. Check a client against those conditions before configuring the credential.